To swear that a DMCA takedown notice is accurate and that the signer may assert the right, a sender can write: "I swear, under penalty of perjury, that the information in this notification is accurate and that I am the copyright owner, or am authorized to act on behalf of the owner, of an exclusive right that is allegedly infringed." This first-person version of the statutory requirement is the accuracy and authority statement given by the takedown skill in the ip-legal plugin of Anthropic's claude-for-legal repository.